`Program.cs` in a C# Model Context Protocol (MCP) server with standard I/O transport sets up a console application in a few steps. It creates an empty application builder, calls `AddMcpServer()` chained with `WithStdioServerTransport()` and `WithToolsFromAssembly()`, builds the app, and awaits `RunAsync()`. The file imports `Microsoft.Extensions.DependencyInjection`, `Microsoft.Extensions.Hosting` and `ModelContextProtocol`.

```csharp
using Microsoft.Extensions.DependencyInjection;
using Microsoft.Extensions.Hosting;
using ModelContextProtocol;

var builder = Host.CreateEmptyApplicationBuilder(settings: null);

builder.Services.AddMcpServer()
    .WithStdioServerTransport()
    .WithToolsFromAssembly();

var app = builder.Build();

await app.RunAsync();
```